On his train commute, a paralegal named Owen watches lesson videos in Claude Academy. The introductions feel slow to him, and on days when he forgets his earbuds he would rather read the material than listen.

The video player covers the first problem directly. Owen opens the gear menu in the player and chooses a playback speed, which lets him move faster through familiar parts.

For reading, he looks under the player, where a lesson video's transcript appears. Only some lesson videos in Claude Academy have a transcript, so he checks each lesson before counting on it for a silent ride. A video without one has to be watched.